"Openness to adapting" was Seth Hain's answer when Anthropic's Jonathan Dahlberg asked which skills matter most as AI evolves. Hain, Epic's SVP of R&D, said the people moving ahead fastest are those exploring and quickly adapting to what the technology makes possible. He added that a medical record moving from the emergency department (ED) to the back office and then to a patient's follow-up care at home involves over a hundred handoffs, and that people immersed in that process will be able to guide AI tools to create the next generation of software.